**Q: I'm new to Zoom integrations. In the Zoom plugin's example AI pipeline, where does the meeting data come from? Do I need separate connections for sound, camera and text?**

You don't, at least in that example. The AI Integration use-case guide in the partner-built Zoom plugin, part of Anthropic's knowledge-work-plugins GitHub repository, draws its example AI pipeline architecture with one entry point at the top: an RTMS WebSocket. RTMS stands for real-time media streams, the means by which an app gets live access to a Zoom meeting's media. From that single WebSocket connection the example branches into three streams: an audio stream, a video stream and a transcript. Everything further down the pipeline works from one of those three.